`status` (`Status` in C# and Go) takes one of five values on a dream, the research-preview Claude Managed Agents job that rebuilds a memory store from past sessions.

- `pending`: the dream was successfully created and is queued.
- `running`: the pipeline is processing.
- `completed`: the dream finished successfully, and `outputs` holds the new memory store.
- `failed`: the run ended with an error.
- `canceled`: the run was canceled.